**Q: We trimmed our Claude API tool definitions and deployed. New chats work, but sessions that were already open started getting rejected. What did we miss?**

Those open sessions saw your deploy as an edit. Moving content out of `system` or `tools` changes the bytes for conversations in flight, so each takes one cold prompt-cache miss. Where the preserved-thinking check is enforced (the check that ties each thinking block to the conversation that produced it), they are also rejected until their thinking blocks are dropped.

The fix belongs in your harness: store the `system` and `tools` bytes that each conversation started with, keep sending those to it, and give the new bytes to new conversations only. If your harness can't do that, expect the miss and the rejections on such deploys.